**Q: I'm doing a big refactor with Claude Code and approving every file edit is wearing me out. Can I let edits through but still get asked about other commands?**

Accept Edits mode fits that. It's a Claude Code permission mode that auto-approves file edits, plus a fixed set of filesystem Bash commands like `mkdir`, `touch`, `rm`, `mv`, `cp` and `sed`, for paths in the working directory. That set includes `rm` and `mv`, so deletions and moves inside the working directory go through unprompted too. On your own computer, you still get a prompt for other Bash commands that aren't read-only and for paths outside that scope. The prompting described here is for local sessions; for a cloud session, check the Claude Code documentation on permission modes.